**Q: I assumed `scripts/build_wheel.py` in the Claude Agent SDK for Python repo only zips up the Python code, and that I have to fetch the Claude Code CLI myself first. Is that right?**

No, the script fetches the CLI for you. Running `python scripts/build_wheel.py` performs four steps in order:

1. It downloads the Claude Code CLI for your platform.
2. It bundles that CLI in the wheel.
3. It builds both the wheel and a source distribution.
4. It checks the package with twine.

So one run yields two artifacts, and they are validated at the end. Install the build dependencies beforehand with `pip install build twine`.